A careless, rapid reply to a request that deserved attention is one reason to revisit how Claude reasons. The reverse, long deliberation over something simple, is another, and so is a conversation with only a few difficult turns. Without evidence of overthinking or underthinking from their own testing, developers on Claude Platform should keep the default, where the request and the model's default effort determine the amount. What these signs call for adjusting is adaptive thinking.